Security researchers who act in good faith to find and report potential vulnerabilities do work that Anthropic says it appreciates. The company also describes keeping its systems and user data secure as its top priority. Both of these statements by Anthropic come from SECURITY.md, the security policy file in the Claude Code Action repository on GitHub, anthropics/claude-code-action.